A data engineer at a bike-share operator watches trip records grow every day. He wants his Rill project laid out sensibly, and he wants its tables loaded in increments and split into partitions. Two skills in the Rill plugin from the Claude marketplace match these goals. The rill-development skill covers project structure and development patterns, which addresses how the project is organized. The rill-model skill covers data models with incremental and partitioned loading, which addresses how the trip data comes in. Both belong to the plugin's eight skills for Rill, a code-first business intelligence tool built on YAML and SQL resources. He can work on the project files so the skills load automatically, or ask directly with a prompt such as the listing's example, "Add an incremental model that ingests data from S3".